# Setting Up Channels in the Zoom Contact Center Android SDK

The partner-built Zoom plugin in Anthropic's knowledge-work-plugins GitHub repository is a Claude plugin for planning, building and debugging Zoom integrations. Its references include a lifecycle guide for the Zoom Contact Center Android SDK, which covers several channels: Chat, ZVA, video and scheduled callback. Before any of them launches, the app does its setup work at two levels.

## Application level

The SDK is initialized once, in `Application.onCreate`. Setting or updating the context user name is optional, and when an app does it, the guide places that step before channel launch.

## Channel level

Preparing a channel takes four steps in the guide's order. The app obtains a service from `ZoomCCInterface`, builds a `ZoomCCItem`, passes that item to the service, and then adds one or more listeners. The third step is this call:

```
service.init(item)
```

The `ZoomCCItem` is the object that carries the values used to initialize the service. It is built with `sdkType`, with either `entryId` or `apiKey`, and with `serverType`. Campaign fields are added when they are needed.

## Reinitializing for campaigns

Campaign mode is a flow in which the channel is picked from campaign metadata. The app first requests campaigns using the campaign API key and then selects a channel from the metadata. After that selection, the service is reinitialized with a campaign-mode item. The guide attaches a condition to switching: channel services that conflict should be released or ended before the switch takes place.